A double underline below net income and a single underline above each subtotal mark the income statement in a standardized data pack workbook. On that sheet a reader learns from a clear label at the top whether figures are in $ millions or $ thousands. Column headings are years stored as text, which prevents a year from displaying with a comma, as in 2,024. Figures are aligned to the right and financial data is in accounting format. These conventions belong to the Historical Financials tab of datapack-builder, a skill in the anthropics/financial-services GitHub repository.